**Prompted again for an MCP skill you already allowed**

Selecting **Allow this version** normally stops Claude Code (v2.1.331 or newer) from prompting about an MCP server's skill until its files change, yet one permission mode shows the prompt anyway. That happens even with no ask rule and without **Restrict to Always ask**. Under the same conditions the opposite can also occur: in terminal sessions where bypass is available, the skill may load with no prompt at all. Both behaviors belong to plan mode.